On one test run, a natural-language-to-SQL tool used noticeably fewer tokens with a smarter Claude tier than with the tier below it. An analyst wants to plug that percentage into every forecast for the company's Claude API workloads.

The direction is usable; the percentage is not. Smarter Claude model tiers spend fewer tokens per task, but how much fewer depends on the workload regime and on which pair of models is compared. The token economies measured so far are single-draw readings, so they indicate direction, not magnitude.

In a model × effort cost search, such evidence has a narrower role. At the cost-plausibility screen, which decides which tiers enter the grid, measured or reported signs that a tier closes its price gap in this workload's regime keep that tier in. The actual saving comes from running the cell on the tool's own eval.